Workflows and agents are two ways to build applications with Claude, and Claude Academy's course on Claude with Google Cloud's Vertex AI assigns each to a different situation. A workflow is a structured sequence of steps that the developer defines, and it excels when the exact steps needed to complete a task are known. An agent gives Claude a goal and a set of tools and lets Claude work out how to combine them, which suits tasks where the path forward isn't clear. Agents come with significant drawbacks in reliability and cost.